An IT administrator at a university has seen open directories fill up with junk entries. Before recommending a public list of MCP servers as a reference for staff, she wants to know what keeps it clean.

The MCP Registry, the official metadata repository for publicly accessible MCP servers, is in preview and uses three mechanisms against spam. First, namespace authentication: publishers must verify ownership of their namespace through GitHub, DNS or HTTP challenges. Second, character limits and validation: free-form fields have strict length limits and regex validation. Third, manual takedown: the registry maintainers can remove spam or malicious servers by hand, as detailed in the Moderation Policy. These measures address spam. Scanning of server code is a separate matter, which the MCP Registry delegates to package registries and downstream aggregators.